# Five mistaken beliefs about Compliance API setup

**"Our Claude Enterprise parent organization is missing from Claude Console, so something is broken."** Its absence from `platform.claude.com` is expected. The parent exists to centralize identity, SSO and SCIM for its linked organizations, which are the workload organizations beneath it. It has no workloads, Claude API keys or Admin API keys of its own. Go to **Organization settings** in claude.ai for Compliance Access Keys.

**"Any Anthropic key we already hold will do."** Two common keys do not work with the Compliance API. The Claude API key (`sk-ant-api03-...`, from the Claude Console's API keys page) is for calling Claude models. The Analytics API key, from the API settings page in claude.ai, is for the Claude Enterprise Analytics API.

**"A key is enough for every request."** Reading a flagged message calls for an access token, and an API key does not substitute for it.

**"Enabling the API only opens some endpoints."** It also begins activity recording. In Claude Enterprise organizations it additionally begins capturing transcripts of local sessions, meaning sessions that run on users' machines.

**"The admin of a linked Console organization can flip the switch."** A Claude Console organization that is linked to a parent and has no Enterprise Frontier Safeguards (EFS) has no such switch in Claude Console. The people who manage the parent enable the API, or the organization turns to its account team. Acceptance of the EFS and Enterprise Data Controls terms is a different case: it turns the Compliance API on, and a linked Console organization that has accepted those terms bypasses the standard setup steps.